**Several presses of the same key in one call**

Skipping ahead four fields in a form with Tab doesn't require four separate tool calls. Claude's computer use toolset (`computer_toolset_20260801`) can express the keypress once and attach a count, so your handler should read that number and loop accordingly:

```json
"input": {"text": "Tab", "repeat": 4}
```

The count lives in `repeat`, and the member that accepts it is `key`. Such a call is a `tool_use` block marked `"name": "key"` and `"toolset_name": "computer"`.